# Mentoring session: where does a new rule go in a Claude conversation?

*Two engineers discuss a recipe assistant built on the Claude Messages API with `claude-sonnet-5-6`.*

**Junior:** Twenty turns in, the app switches to metric units. I was going to rewrite the `system` field.

**Senior:** Consider the order of the prompt first. Prompt caching reuses the unchanged beginning of a request, called the prefix. The `tools` array leads that prefix, and the top-level `system` field comes before all the messages. Rewrite `system` and everything after it drops out of the cache. Rewrite `tools` and the whole conversation does.

**Junior:** Then I put the rule in a user message?

**Senior:** Append a system message at the point where the rule begins:

```json
{"role": "system", "content": [{"type": "text", "text": "Use metric units from now on."}]}
```

Nothing earlier changes, so your next request still reads the prefix from cache. On `claude-sonnet-5-6`, that text is applied as a system instruction rather than as ordinary user text.

**Junior:** Should every instruction move into `messages`?

**Senior:** No. Whatever you know before the first turn stays in top-level `system`, where it belongs to the stable prefix and later turns get cache hits. You also fall back to that field if a model lacks mid-conversation system messages and you can't migrate to one that has them.

**Junior:** We may rebuild this on Managed Agents.

**Senior:** The mechanism changes there. You send a `system.message` event, which applies to that turn and to all turns after it. The agent's own `system` field can't be changed while a session is running.